One `id` column is all that a developer at a ceramics manufacturer planned for the table of decisions made by the company's Claude screening server. A colleague points out that the table must both ignore repeated deliveries and line up with Anthropic's list of blocked requests.

In Inference hooks, a feature for Claude Enterprise organizations only, those jobs belong to two identifiers. The `webhook-id` header, equal to the body's `request_id`, arrives from Anthropic, is unique for each delivery and is reused by a connection-failure retry, so it keys the records and removes duplicates. The `reference_id` travels the other way: the AI security server returns it with the verdict, and it appears on the `inference_hooks_request_denied` activity that the Activity Feed holds for every denial. The table therefore gets `webhook-id` as its key and a second column for `reference_id`, used to join denials from the feed.